**Step 1 of the GKE `v1beta1` migration for `cma-sandboxes`**

Step 1 of the move to the `v1beta1` Agent Sandbox API updates the Helm release that runs Claude Managed Agents sandboxes on GKE. It deletes the warm pool, which is empty on GKE, because what the earlier controller recorded on it would stop a later `helm upgrade`. It then upgrades the release, with digests or `image.tag` moved if set and any `gke.sandboxAPIVersion` removed, and restarts the dispatcher. Helm 4.0.0 to 4.1.0 deletes an object whose API version changes, so the chart refuses any upgrade with it while both versions are served.

```sh
kubectl -n cma delete sandboxwarmpool cma-sandbox
helm upgrade cma oci://us-docker.pkg.dev/anthropic-public-registry/sandboxes/charts/cma-sandboxes --version <newer version> --namespace cma -f cma-values.yaml --wait
kubectl -n cma rollout restart deployment cma-dispatcher
```